**Declaring components in a marketplace entry for a plugin with `plugin.json`**

If a Claude Code plugin already has a `plugin.json` and you want its marketplace entry to declare `commands`, `agents`, `skills`, `hooks`, `outputStyles`, or `themes`, give the entry `strict: true`; Claude Code then appends those fields to `plugin.json`. With `strict: false` in the entry, any one of those fields prevents the plugin from loading, unless you remove it from the entry. The failure is reported as `Plugin <name> has conflicting manifests: both plugin.json and marketplace entry specify components.`